**Is it true that AirOps credits Anthropic's agent tooling for getting its content marketing agents to enterprise quality?**

Yes, and the credit is specifically for iteration speed. In the description of its Code w/ Claude 2026 session, "How AirOps chases friction to build AI products with Claude," AirOps wrote that "Claude Managed Agents and the Claude Agent SDK let us iterate fast enough to hit that bar." The bar it refers to is the enterprise quality bar for agents shipped into content marketing, which AirOps counted among the harder problems of that work. This is AirOps' own account of building AirOps Next (Quill, Playbooks and Inbox) on top of those two tools.